**Q: Most of this agent's sessions are idle. Surely those are untouched if I pause it? (Self-hosted Claude Managed Agents.)**

Idle sessions are affected too. Pausing an agent ends the sandboxes of its sessions, idle ones included. The effect can also reach sessions that belong to another agent: when the paused agent is running a command in a coordinator's session, that session's sandbox ends as well.

Unpausing doesn't reverse the loss. The processes that were running in those sandboxes don't come back, nor do their logs, nor do files stored outside a `/workspace` volume. A background process or a scratch file kept elsewhere in an idle session's sandbox is gone after the pause, so weigh that before you send the request.